# Design note: defining "verified" for a tunnel with more than one deployment

**Context.** Our MCP tunnel in Claude Enterprise is growing beyond one Linux host running Docker Compose. We need a shared rule for when the tunnel counts as tested.

**The test.** The trigger stays the same however many deployments exist. A member of the organization opens their connector settings in claude.ai, finds the custom connector for one of our MCP servers, and signs in with **Connect**. The member then asks Claude to use one of that connector's tools.

**The evidence.** The stack's proxy, `mcp-proxy`, logs a `request completed` line. A `status` of `200` or `202` on the connector's line at the time of the call shows that the tunnel works. On a Docker Compose host, we read the line with this command within 2 minutes of the call:

```bash
docker compose logs --since 2m mcp-proxy | grep "request completed"
```

**Rule 1: by default, every cluster and host must show a line.** When the tunnel runs on several clusters or hosts, we read the `mcp-proxy` log on each. The member repeats the tool call until every one of them has a new `request completed` line.

**Rule 2: a procedure can narrow the target.** If the procedure that we're following names the install to test, the every-host requirement doesn't apply, and we check the named install.

**Rule 3: a further install proves itself.** When a Docker Compose deployment is another install of a tunnel that already exists, the passing line has to come from that install's own `mcp-proxy` log. We keep repeating the call until that log shows `request completed` with `200` or `202`. A good answer from Claude in claude.ai doesn't replace that line.